**Two CloudTrail entries for one Claude Tag sign-in**

A pair of CloudTrail events on an IAM role connected to Claude Tag can come from just one sign-in. The first attempt goes to `sts.us-east-1.amazonaws.com`, and a second attempt at the global endpoint `sts.amazonaws.com` can follow when the regional one refuses or stays silent. These records arrive after a delay of a few minutes and are found in a multi-region trail or in US East (N. Virginia). To identify them, look for the provider `identity.anthropic.com/agents` on events named `AssumeRoleWithWebIdentity`.